The On-Call Kit from Anthropic (anthropics/oncall-kit) is installed by copying files into the repository that the on-call channel will read, usually the team or infra repo. The required items are the whole rules block of `CLAUDE.md`, merged verbatim into the repo's own `CLAUDE.md`; `skills/` (oncall-setup, triage, handoff and optionally weather); `templates/`; `eval/replay.md`; `ONBOARD.md`; and `README.md`, which the oncall-setup skill reads by name. Two folders are optional: `test-fixtures/`, the demo and regression test, and `hooks/`, for plugin installs only.